Shutting a principal out of batch work on Claude Platform on AWS takes one IAM statement with the `Deny` effect on all resources. Batch results need no separate entry: the action that governs reading batch metadata governs reading results too, and denying it stops the two together. That action is `aws-external-anthropic:GetBatchInference`, denied alongside the create and list actions.

```json
"Effect": "Deny",
"Resource": "*",
"Action": [
  "aws-external-anthropic:ListBatchInferences",
  "aws-external-anthropic:GetBatchInference",
  "aws-external-anthropic:CreateBatchInference"
]
```